**The same parsing error from three SDK entry points**

`pydantic.ValidationError` in Python and `AnthropicError` in TypeScript aren't limited to `client.messages.parse()`. Truncated JSON also raises them from a Claude SDK stream helper that has an output format, and a tool runner configured with one can throw them as well. With some exceptions, that runner also leaves unexecuted any tool calls remaining in the response. The error won't name the cause, which on models later than Claude 5.5 can be the stop reason `schema_enforcement_failed`, meaning the structured output missed its schema.